**`FileTransferProgress`, `InvitePhoneUserInfo` and `ZoomVideoSDKSteamingJoinContext`**

`FileTransferProgress` is a struct in the Zoom Video SDK for Linux that reports `transferredSize` and `totalSize`, both `unsigned long long`, along with a float `percentage`. `InvitePhoneUserInfo` holds three strings: `countryCode`, `phoneNumber` and `displayName`. `ZoomVideoSDKSteamingJoinContext` is the streaming join context struct, and its name is spelled "Steaming", without the r of "Streaming".

```cpp
struct FileTransferProgress {
    unsigned long long transferredSize;
    unsigned long long totalSize;
    float percentage;
};

struct ZoomVideoSDKSteamingJoinContext {
    // Streaming join context
};
```